**Q: How do I find out who made a Managed Agents agent on Amazon Bedrock using Terraform?**

Read `created_by` on the `anthropic_beta_bedrock_agent` data source of the Anthropic Terraform provider. It identifies the caller that created the agent, stays the same on every version, and is null when no creator was recorded. The attribute has four nested forms:

- `iam_user_actor`, with `arn` and `iam_user_id`, for an IAM user.
- `person_actor`, with `issuer` (the person's identity provider) and `subject` (the person's subject at that provider).
- `role_actor`, with `arn` and `role_id`, for an IAM role.
- `root_user_actor`, with only `arn`, for the root user.